**Anthropic Python SDK or Boto3? Deciding who controls the API version**

Python code has two ways to call Claude on Amazon Bedrock's `bedrock-runtime` endpoint (the home of the `InvokeModel` and `Converse` APIs). One clear difference between them is where the API version of a request comes from.

The question matters for older models. Claude models numbered 4.6 or lower have no support for API version `2026-10-21` on Bedrock, so sending it to them risks a 400 error. The most recent Anthropic SDK uses exactly that version as its default, Bedrock requests included.

**Option A: the Anthropic Python SDK.** The library supplies the API version, so the installed release decides what is sent. This command adds the Bedrock extra and caps the package below major version 2:

```bash
pip install -U "anthropic[bedrock]<2"
```

Even with `-U`, the `<2` bound holds the install on the last major version that predates `2026-10-21`. A project that calls models numbered 4.6 or lower must keep its version pinned wherever the package is installed.

**Option B: Boto3, an AWS SDK for Python.** With `InvokeModel`, the developer writes `anthropic_version` into the request body. The Anthropic SDK's new default plays no part in such requests.

```bash
pip install "boto3>=1.28.59"
```

| Question | Anthropic Python SDK | Boto3 with `InvokeModel` |
|---|---|---|
| Who sets the API version? | The SDK, by default | The developer, in the body |
| Does the `2026-10-21` default apply? | Yes, in the latest release | No |
| Version constraint at install | `<2` | `>=1.28.59` |